Coming from server work, a backend programmer waits for a sign-in result the way he always has: first by pausing until a flag flips, then by blocking the thread until it is notified. Both attempts hang.

The partner-built Zoom plugin's Windows message loop guide, in Anthropic's knowledge-work-plugins repository, names both as common mistakes with the Zoom Windows SDK. One is just sleeping, and the other is waiting on a `std::condition_variable`:

```cpp
while (!g_authenticated) {
    std::this_thread::sleep_for(std::chrono::seconds(1));
}
```

```cpp
std::unique_lock<std::mutex> lock(mutex);
cv.wait(lock, []{ return g_authenticated; });
```

Neither processes Windows messages, and the SDK dispatches its callbacks through those messages, so the callbacks never fire. The correct form combines a message loop with the condition check:

```cpp
while (!g_authenticated) {
    MSG msg;
    while (PeekMessage(&msg, NULL, 0, 0, PM_REMOVE)) {
        TranslateMessage(&msg);
        DispatchMessage(&msg);
    }
    std::this_thread::sleep_for(std::chrono::milliseconds(100));
}
```